Does AI-generated material show up in the finished work that an audience encounters? That question separates the shapes that a creator's decision about AI tends to take, placing Co-Creator and Medium apart from No AI, Consultant, and Tool Builder. These are the five common Delegation decision outcomes identified in the Claude Academy course "AI Fluency for creative work".